Editing an attribute description in Anthropic's Terraform provider can cause trouble for a later change: if the edit deletes a value such as a quoted literal or a number, the next pull request may get an `uncovered` finding, meaning a path could not be tested. The check for it is to pass the edited checkout as both the old and the new checkout, comparing it with itself. This precaution comes from the README of `tfcompat` in anthropics/terraform-provider-anthropic, a tool that draws test values from those descriptions.